"Build an agent that thinks across tool calls" is an Anthropic tutorial for Claude Platform. It walks through a small inventory agent that answers questions about a shop's stock by looking up records with a single tool, `get_record`. The agent reasons between its tool calls and keeps that reasoning from one conversation turn to the next. Two prerequisites apply: the Claude SDK for your programming language and a credential for the Claude API.